The manager-report skill in the Common Room plugin measures sequence sends per rep by querying `records` by `["rep"]` with `filters.repMetrics: ["recordsAddedToSep"]` and `sepDestinations` set to the sequence destinations. The figures are distinct contacts, which makes them lower than an `actions` count. The skill also notes that each rep's `lastActiveAt` (latest page view) and `lastActionedAt` (latest action) are not limited to the time window being queried.